Ten minutes before the lunch rush, a food-truck operator tells his assistant he has almost no time for setup questions. The smb-onboard skill in Anthropic's Small Business plugin allows for this. Its onboarding interview normally has five questions, covering kind of business, number of employees, top headaches, tools used and check-in frequency. If the owner signals that they are in a hurry, Claude may compress the interview to three: industry, headaches and tools.

That is the floor, because the skill says those three must never be skipped. The questions dropped in the short version are the ones on headcount and check-in frequency. The operator would still be asked what kind of business he runs, what is causing him trouble and which tools he uses. Compression depends on the owner's signal of hurry.